**Questions and answers: sending and migrating messages in Zoom Team Chat**

These answers describe the Zoom Team Chat API, whose base URL is `https://api.zoom.us/v2`, as inventoried in team-chat.md from the Zoom plugin in anthropics/knowledge-work-plugins.

*Which endpoint sends a chat message?* The Chat Messages tag uses POST `/chat/users/{userId}/messages`, whose operation ID is `sendaChatMessage`. Switching the method to GET gives `getChatMessages`, a list of the user's chat messages.

*Is there a separate endpoint for IM messages?* Yes. The IM Chat tag consists of one operation, `sendimmessages`, which sends IM messages through POST `/im/users/me/chat/messages`.

*How are messages migrated rather than sent?* The Chat Migration tag provides `MigrateChatMessages` at POST `/chat/migration/messages`. Message reactions have their own operation, `MigrateChatMessageReactions`, at POST `/chat/migration/emoji_reactions`.

*What else can be migrated?* Three more POST operations cover the rest:

```
POST /chat/migration/users/{identifier}/channels
POST /chat/migration/channels/{channelId}/members
POST /chat/migration/users/{identifier}/events
```

In that order they are `MigrateAChatChannel` for a chat channel, `MigrateChannelMembers` for channel members, and `Migrate1:1ConversationOrChannelOperations` for 1:1 conversation or channel operations.

*Where do the migrated IDs come from?* Two GET operations under `/chat/migration/mappings/` return them. `getMigrationChannelsMapping` calls `/chat/migration/mappings/channels` for migrated Zoom channel IDs, and `getMigrationUsersMapping` calls `/chat/migration/mappings/users` for migrated Zoom user IDs.